Priya, a backend engineer, connected an internal knowledge server to Claude Code. It ships reusable instruction packs, and she wants control over when Claude picks them up. So far she has been typing "ask me before loading anything from that server" at the start of each session.

Those packs are MCP skills, which an MCP (Model Context Protocol) server provides alongside its tools. Claude Code permission rules replace her daily reminder. A rule can block a server's skills, make her see a prompt each time Claude loads one, or skip the prompt. In the terminal, she adds a rule by running:

```text
/permissions
```

A rule that covers a whole server's skills has the form `Skill(mcp__<server>__*)`, so a server named `docs` uses `Skill(mcp__docs__*)`. Rules in this form require Claude Code v2.1.331 or later, so Priya checks her version first.